**I was planning to use `peer-video-state-change` in the Zoom Video SDK for Web to show my own camera preview once I start video. It covers me too, doesn't it?**

It does not. `peer-video-state-change` fires when a remote participant's video starts or stops, and the partner-built Zoom plugin's event-handling guide states that it is for remote video, "Not your own video". Changes to your local capture state arrive through a different event, `video-capturing-change`. Use the peer event to render other people:

```javascript
client.on('peer-video-state-change', async (payload) => {
  const { action, userId } = payload;
  if (action === 'Start') {
    const element = await stream.attachVideo(userId, VideoQuality.Video_360P);
    document.getElementById(`video-${userId}`)?.appendChild(element);
  } else if (action === 'Stop') {
    await stream.detachVideo(userId);
  }
});
```